# Decision guide: how far to trust a `prefix_diff.py` result

`prefix_diff.py` compares consecutive Claude API request bodies from one captured conversation. It looks for edits that would invalidate earlier reasoning on models with preserved thinking, such as Claude Mythos 5.1 and Claude Fable 5.2, where each `thinking` block is checked against the conversation preceding it. Use these questions before acting on a result.

**Did the later request replay any thinking?** Find the line `replayed thinking blocks in the later request: N`. A count of 0 means no block existed to check. Draw no conclusion about preserved thinking from that pair. Opening pairs commonly show 0, and so do harnesses that strip thinking.

**Is the verdict `MATCH` or `MISMATCH`?** Every pair receives one of the two. A mismatch adds fields in the API's own terms, such as `kind=system_changed; pattern=system_rerendered; sections=system; changed_validated=system.0`.

**Are you relying on `pattern`?** That value is the script's guess, phrased in API words. If the API's own response header names something different, believe the header.

**Did the comparison start at a compaction block?** Threshold compaction is the API's own compaction of a long conversation. The check on `messages` restarts at the last threshold compaction block, so messages ahead of it are not compared. The script states when it compared from such a block, and a `MATCH` then says nothing about whether those earlier messages were identical.

**Did a deferred tool differ without being reported?** This is expected when the tool uses `defer_loading` and no tool result, tool-search result, or `tool_addition` has named it so far. Until then the comparison leaves it out.